**Q: Is an agent on the Claude API stuck with one round of reasoning up front, or can it reconsider after each tool result and remember that later?**

It can do both. An agent with tools can reason between its calls and keep that reasoning from one turn to the next. With adaptive thinking, Claude thinks after a tool result when the result calls for it, on every model that has adaptive thinking. Extended thinking, which is deprecated, does so only with a beta. One turn might look like this:

```text
User:      What's the weather in Paris?
Assistant: [thinking] [tool_use: get_weather]
User:      [tool_result: 20°C, sunny]
Assistant: [thinking] [text: It's 20°C and sunny in Paris.]
```

Either thinking block can be absent. When returning tool results, send every `thinking` and `redacted_thinking` block back in its original order.